Sofia coordinates releases and mentions her Linear agent on many issues over several weeks. She wants something to carry over from one session to the next.

For cross-session persistence, the Linear × Claude Managed Agents bridge in anthropics/claude-quickstarts offers a memory store extension with three steps. She adds a file named `memory_stores/<name>.yaml`. She applies it with the `ant` CLI, for example `ant apply --yes agents environments memory_stores`, which creates the store and records it in `claude-lock.json`. Then she passes the store as a resource on `sessions.create`, using its ID from `claude-lock.json`:

```
resources: [{type: "memory_store", ...}]
```

The ID is read in `src/resources.ts` the way the agent's ID is, and the full shape comes from the `/claude-api` skill's `shared/managed-agents-*.md` docs.